**Which Models API field tells me a Claude model can use the code execution tool?**

*I've been checking `capabilities.code_execution` before adding the code execution tool to my request. That's the right flag, isn't it?*

No, that flag answers a different question. In the Claude Models API (`GET /v1/models` and `GET /v1/models/{model_id}`), two fields have similar names:

- `capabilities.server_tools.code_execution` reports whether the model accepts the code execution tool. This is the one you want.
- The top-level `capabilities.code_execution` reports whether code can call the other tools in your request.

Switch your check to the nested field under `server_tools`, which was added on October 6, 2026. Read the top-level field only when you need to know about code calling your request's other tools.